**Can any Haiku model keep its thinking through a compaction, or is that reserved for bigger families?**

Claude Haiku 5.5 can, and no other Haiku model is listed. Compaction and preserved thinking is the Messages API beta (header `compact-2026-09-04`) that lets thinking blocks stay valid in turns kept after an API-written summary. Claude Haiku 5.5 supports it on every listed platform, as do Claude Opus 5.5 and Claude Sonnet 5.5: the Claude API, Claude Models on Google Cloud (Google managed), Microsoft Foundry (hosted on Anthropic or on Azure), Amazon Bedrock and Claude Platform on AWS.

One limit applies on Claude Haiku 5.5 and Claude Sonnet 5.5: `block_binding`, the setting that controls how invalid thinking blocks are handled, works only with `thinking: {"type": "adaptive"}`.